**Lab notebook: an afternoon with Claude Managed Agents and the Python SDK**

**Entry 1.** Ran `pip install anthropic`. Managed Agents needs `import anthropic` and a client; the resources are under `beta`, as `client.beta.environments`, `client.beta.agents` and `client.beta.sessions`.

**Entry 2.** Almost pasted a key into the script, then removed it. For local work the argument-free `anthropic.Anthropic()` is preferred, since it resolves credentials from `ANTHROPIC_API_KEY`, from `ANTHROPIC_AUTH_TOKEN`, or from an `ant auth login` profile. The `api_key=` argument is for injecting a particular key, which this experiment does not require.

**Entry 3.** With a cloud environment in place, the smallest flow has two steps: make the agent, then open a session on it.

```python
import anthropic

client = anthropic.Anthropic()

environment = client.beta.environments.create(
    name="my-dev-env",
    config={
        "type": "cloud",
        "networking": {"type": "limited", "allow_package_managers": True, "allow_mcp_servers": True},
    },
)

agent = client.beta.agents.create(
    name="Coding Assistant",
    model="claude-opus-5-6",
    tools=[
        {
            "type": "agent_toolset_20260401",
            "default_config": {"enabled": True, "permission_policy": {"type": "auto"}},
            "configs": [
                {"name": "web_fetch", "enabled": False},
                {"name": "web_search", "enabled": False},
            ],
        },
    ],
)

session = client.beta.sessions.create(
    agent={"type": "agent", "id": agent.id, "version": agent.version},
    environment_id=environment.id,
    async_tools={"type": "enabled"},
)
print(session.id, session.status)
print(f"https://platform.claude.com/workspaces/default/agents/sessions/{session.id}")
```

**Entry 4.** The returned session offers `session.id` and `session.status`. The last line prints the address of the session's trace. It assumes a key from the Default workspace; with a key from another workspace, that workspace's ID replaces `default` in the path.

**Entry 5.** Notes before reuse: this script creates the agent inline only because it is an experiment, and production code keeps that call in setup. The `auto` policy also means a tool call can pause, so an event loop must answer it, with `deny` when nobody is watching.